**My Go process restarted while a Claude Managed Agents tool call was waiting for approval. After reconnecting I skip everything old. Do I owe that call anything?**

You do. A call whose evaluated permission is `ask` is paused for your decision, and reconnecting doesn't settle it. While listing history, look for any `ask` call that has no confirmation and no result, and answer it just as you answer paused calls on the live stream: send a tool confirmation through `OfUserToolConfirmation` in the Anthropic Go SDK.

```go
_, err := client.Beta.Sessions.Events.Send(ctx, session.ID, anthropic.BetaSessionEventSendParams{
    Events: []anthropic.BetaManagedAgentsEventParamsUnion{{
        OfUserToolConfirmation: &anthropic.BetaManagedAgentsUserToolConfirmationEventParams{
            ToolUseID: pending.ID, // the paused event
            Result:    anthropic.BetaManagedAgentsUserToolConfirmationEventParamsResultAllow,
        },
    }},
})
```

Use `BetaManagedAgentsUserToolConfirmationEventParamsResultDeny` to refuse, and deny when nobody is attending the session.